For Claude to use an API key you saved for a site that a Claude Science plugin relies on, that site should not also appear among your allowed websites. Taking it off has a cost, since code that isn't part of your plugins may no longer reach the site. Team and Enterprise members ask an Owner to make the change, while others remove the entry themselves in **Settings > Capabilities**.